**I saved a Zoom meeting ID but lost the join link. How do I look the meeting up again?**

Request the meeting's details by ID. The Zoom plugin for Claude, in the anthropics/knowledge-work-plugins repository, shows in its rest-api skill that `GET https://api.zoom.us/v2/meetings/{meetingId}` returns JSON with fields including `topic`, `start_time` and `join_url`. The request carries your access token as a bearer token:

```bash
curl "https://api.zoom.us/v2/meetings/93123456789" \
  -H "Authorization: Bearer ACCESS_TOKEN"
```

In Node.js, the plugin's `getMeeting(accessToken, meetingId)` helper makes the same request with `fetch` and returns the parsed JSON, so the link is available as `meeting.join_url`.